# Practice-Level Context Compared with Matter Workspaces in material-contract-schedule

The material-contract-schedule skill builds a deal's schedule of Material Contracts and is part of the corporate-legal plugin in Anthropic's claude-for-legal repository. It can run with matter workspaces off or on. A matter workspace is a folder for one matter, with its own `matter.md` file. The setting that selects the mode is `Enabled`, under `## Matter workspaces` in the practice-level CLAUDE.md, and the skill tells Claude to check it.

| | Workspaces off | Workspaces enabled |
|---|---|---|
| Setting | `Enabled` is `✗`, the default for in-house users | Enabled |
| Context used | Practice-level context | The active matter's `matter.md`, for matter-specific context and overrides |
| Prompt to the user | None, because the matter machinery is invisible | Asked only when no matter is active |

The prompt in the enabled mode reads: "Which matter is this for? Run `/corporate-legal:matter-workspace switch <slug>` or say `practice-level`."

Two further rules apply when workspaces are enabled. Outputs are written to the matter folder at `~/.claude/plugins/config/claude-for-legal/corporate-legal/matters/<matter-slug>/`. Claude is also told never to read the files of a different matter unless `Cross-matter context` is `on`.

The drafting rules are the same in both modes. The purchase agreement draft supplies the "Material Contract" definition, and that definition is used over the materiality thresholds in the plugin's CLAUDE.md when the two differ. Schedule data is pulled from existing diligence extractions, and the skill directs Claude to flag a missing field rather than guess at it.